A gym owner named Dele suspects his ads have gone stale, doesn't know which audiences respond, and wonders what rival gyms are running. He also has sign-ups coming through lead forms that he rarely checks.

According to its Claude marketplace listing, the Adspirer Social Ads plugin covers each of these for Meta Ads (Facebook and Instagram) and TikTok Ads. The listing says it can report on spend, ROAS (return on ad spend), CPA (cost per acquisition) and CTR (click-through rate). It can catch creative fatigue, analyze audiences and placements, find wasted spend, research competitor ads, and read lead-form submissions.

Dele would add the plugin to Claude, connect his accounts with `/setup`, and then ask about these areas. For a quick start on the numbers, the `/performance-review` command gives a read-only scorecard compared with the previous period.